# Design note: request fan-out for a Claude spend collector

**Purpose.** The collector pulls cost from the beta Usage and Cost Analytics API for three environments. This note fixes how requests are divided.

**Division by time.** The legacy Usage and Cost API accepted any date range. The Analytics API caps a request at 31 days, or 24 hours with `1m` buckets, so the collector issues one request per calendar month. Backfill stops at the later of January 1, 2026 and 456 days ago, since `starting_at` must satisfy both bounds. Every request includes `ending_at`, which is required whenever `time_bucket_width` is present.

**Claude Platform on AWS: division by region.** A call returns only workspaces in the endpoint's own AWS region, so the collector visits every regional endpoint for each month. It uses the Claude Platform on AWS base URL and authentication, with no Admin API key. IAM must allow `ListAccountCost`, plus `ListAccountUsage` if token counts are added, as both endpoints are offered.

**Claude Models on Google Cloud (Anthropic managed).** Requests go to the organization-level base URL with Google Cloud credentials rather than an Admin API key. Cost requires the `costAnalytics.list` IAM permission; the usage endpoint requires `usageAnalytics.list`.

**Parent organization: no division by child.** A `read:analytics` key created at the parent level reports on the linked child organizations in one query. The Python SDK call for October 2026 spans exactly 31 days:

```python
import anthropic

client = anthropic.Anthropic()

rows = client.beta.organization.analytics.cost.list(
    starting_at="2026-10-01T00:00:00Z",
    ending_at="2026-11-01T00:00:00Z",
    group_by=["organization_id"],
    limit=100,
)

cents_by_org = {row.group.organization_id: row.cost.amount for row in rows}
```

The stored values are decimal strings denominated in cents.